Per-role default models in Claude Enterprise let a custom role carry its own default model, overriding the organization default for that role's members. An admin who sets them should give the budget owner a heads-up, because per-role default models are where the spend settings begin. Models cost different amounts to run, and most members run the model they see when they start a new task, so the default steers most of the organization's spend.